**PayPal, Stripe and Square compared in the review-reputation skill**

In Anthropic's Small Business plugin, the review-reputation skill draws different evidence from different kinds of connector. A CRM yields tickets and feedback. A storefront yields order history with fulfillment and refund patterns, and Shopify's orders, fulfillment times and refunds are read as behavior rather than opinion (the skill covers this in `churn-signals.md`). A payments connector yields disputes and refunds, and the three payments connectors are handled as follows. The "window" is the date range that a run covers.

| Connector | What Claude is told to fetch | Special handling |
|---|---|---|
| PayPal | Disputes opened in the window | Stop at the first rate-limit error |
| Stripe | Disputes and refunds for the window | Surface open evidence deadlines |
| Square | The disputes endpoint, through `make_api_request` | Treat as Stripe |

PayPal carries a warning: the skill notes that it throttles aggressively on wide date windows. When the first rate-limit error arrives, Claude is to stop, continue with the rest of the run, suggest a narrower window rather than retry silently, and record this line in Sources:

```
PayPal: rate-limited — not included
```

Stripe involves two calls. `GET /v1/disputes`, made via `stripe_api_read`, retrieves disputes created in the window with their `reason` and `status`. `GET /v1/refunds` covers the same window, because "a run of refunds against one product is a theme before it is a review."

The field `evidence_details.due_by` on a Stripe dispute is a deadline, and any open one goes into the report's "do these three things" list. Square disputes receive the same treatment.